`connect_with_consolidation` below is a Python SDK implementation of the consolidation pattern for Claude Managed Agents, which merges event history with the live session stream. It calls `client.beta.sessions.events.stream` and then `client.beta.sessions.events.list`. History events that have `processed_at` are yielded and recorded in `seen`; stream events are yielded only when their ID is new.

```python
def connect_with_consolidation(client, session_id):
    stream = client.beta.sessions.events.stream(session_id=session_id)
    history = client.beta.sessions.events.list(session_id=session_id)

    seen = set()
    for ev in history:
        if not ev.processed_at:
            continue
        seen.add(ev.id)
        yield ev
    for ev in stream:
        if ev.id not in seen:
            seen.add(ev.id)
            yield ev
```